**An older blog post says you switch on cache diagnostics with a beta header. Starting a fresh project, should I follow it?**

Skip the header. Cache diagnostics came out of beta on the Claude API on September 23, 2026, and `cache-diagnosis-2026-04-07` stopped being required. The opt-in is now part of the request body: include the `diagnostics` object on your Messages request. On the first turn of a conversation it looks like this:

```json
"diagnostics": {"previous_message_id": null}
```

Code copied from that post won't break on account of the header, since requests that still send it work as before. A new project simply has no need for it.